Java SDK bindings for Claude Managed Agents (beta) are the class, method, namespace and field names through which the Anthropic Java SDK exposes the feature, such as `EnvironmentCreateParams` or `client.beta().sessions().create`. These names should not be extrapolated from the shape of a cURL request or from the SDK of another language. When a needed binding or behavior is unknown, the right move is to look it up in the Java SDK repository or on the relevant docs page, not to guess.